**Oops: I think I stored the setup token where the connect token goes. The tunnel client for our MCP tunnel (Claude Enterprise) now logs `HTTP 401 Unauthorized`. Once I swap in the right one, is the wrong token dead?**

It isn't. For the 401 itself, look at the token's status on the tunnel's page in claude.ai, then replace the connect token. A setup token, or any other kind of key that you stored by mistake, remains valid after the swap. You should revoke it, but check first whether anything else uses it, because revoking cuts off every other use of that credential.